The lead agent in a utility company's outage-response system began with a simple routine. Its instructions now hold a long list of "if this, then that" branches, and the developer maintaining it adds another whenever an unfamiliar report arrives.

According to Anthropic's April 10, 2026 post "Multi-agent coordination patterns," the deciding question is how predictable the workflow structure is. Orchestrator-subagent, in which a lead agent plans, delegates and synthesizes, is the choice when the sequence of steps is known in advance, as in code review: receive a PR, run checks, synthesize results. A message bus, in which events are routed to capable agents that subscribe to them, is the choice when the workflow emerges from events and may vary based on what's discovered.

Her growing branch list matches the signal Anthropic describes: as conditional logic accumulates in the orchestrator, the message bus makes that routing explicit and extensible.